Video is of little use to Daniel, a researcher who ran a focus group over Zoom. He wants the sound, a written version of what was said, and the messages that participants typed, and he needs to tell a programmer which files to collect.

Besides its video views, a Zoom recordings response includes four other file types, as listed in the REST API recordings reference of the Zoom plugin in Anthropic's knowledge-work-plugins repository. `audio_only` is an audio file in M4A format. `audio_transcript` is a transcript in VTT format. `chat_file` is the chat transcript, and `timeline` is the meeting timeline.

Daniel therefore asks for `audio_only` for the sound, `audio_transcript` for the spoken words and `chat_file` for the typed messages. He can add `timeline` if he wants the meeting timeline too.